**Q: When I pass web search results back into the Claude Messages API as input, I think I can drop the page age field. Is that right?**

That's right. The input form, `WebSearchResultBlockParam`, marks `page_age` as an optional string or null. Its other fields are `type: "web_search_result"` and three strings: `encrypted_content`, `title` and `url`. The counterpart type `WebSearchResultBlock` has the same five fields, but there `page_age` is a string or null and is not marked optional. An input block without the field looks like this, with placeholder values:

```json
{
  "type": "web_search_result",
  "encrypted_content": "...",
  "title": "...",
  "url": "..."
}
```

Only `page_age` may be omitted; `encrypted_content`, `title` and `url` are not optional in either form.